**Code review: a Claude Sonnet 5.5 chat request that should skip up-front thinking**

The submitted Python code calls the Messages API for a latency-sensitive chat feature:

```python
import anthropic

client = anthropic.Anthropic()

response = client.messages.create(
    model="claude-sonnet-5-5",
    max_tokens=4096,
    thinking={"type": "between_tools"},
    messages=[{"role": "user", "content": "What does a mutex do?"}],
    output_config={"effort": "xhigh"},
)
```

**Approved: the thinking type.** On Claude Sonnet 5.5, `between_tools` is the value that makes the model respond without thinking first. The value `"disabled"` is not the one to send for this purpose.

**Blocking: the effort value.** Effort controls how many tokens the model spends, and `between_tools` works only at `low`, `medium` and `high`. Combined with `xhigh` or `max`, it produces a 400 error. Those two levels need adaptive thinking, which is the default.

**Suggested change.** Chat and other latency-sensitive work on Claude Sonnet 5.5 should start at `medium` or `low`. The top two levels are justified only when evals show a gain in quality, so change the last argument:

```python
    output_config={"effort": "medium"},
```

**Note on later work.** Supported platforms let Claude Sonnet 5.5 switch effort mid-conversation through a per-message `output_config`, without losing the prompt cache. Under `between_tools`, a per-message `output_config.effort` that differs from the current level returns a 400 error. A feature that varies effort by turn has to use adaptive thinking.

**Note on the limit.** Whenever Claude Sonnet 5.5 thinks, those tokens use up `max_tokens`, whether or not the thinking content comes back. Leave space for both the thinking and the reply.